An engineering manager at a company on a Claude Enterprise plan kept a spreadsheet in which developers noted which initiative each Claude Code session belonged to, so usage could be matched up later. People forgot to fill it in.

The Claude Code command `/project [id|address|clear] [--save]` sets the claude.ai Project for the current session's usage reports. A developer passes the Project's ID or address as the argument; the command also accepts `clear` and an optional `--save` flag.

```
/project <id>
/project clear
```

Several conditions must hold. The command requires Claude Code v2.1.345 or later, and it requires feature-flag fetching. It is available on Enterprise plans, and even there availability depends on the organization's data and compliance setup, so the manager confirmed that setup before announcing the change.